**`redis-cli` is installed, so Redis must already be up in the sandbox. Why would my agent need a setup step?**

Having the client does not mean the server is running. In a Claude Managed Agents (beta) `cloud` sandbox, the Redis 7 server and `redis-cli` are both installed, but the server is not running by default. PostgreSQL 16 works the same way: the server and the `psql` client are present, and the server has not been started. Tell the agent to start whichever server the task needs before connecting.

SQLite is offered differently, through language bindings such as Python's `sqlite3` module:

```python
import sqlite3
```

These database details apply to `cloud` environments. Self-hosted sandboxes contain whatever your worker provides.